Picking a different model for an agent doesn't change whether its sessions can be inspected in the Claude Console. That inspection tool, the session viewer of Claude Managed Agents, is always on and is in beta for every model, whether the agent runs on the Claude API or on Claude Platform on AWS. API access to Managed Agents depends on a required beta header, `managed-agents-2026-04-01`.